Over two years, an architecture firm's scripts have piled up with different Opus and Sonnet model IDs. A developer wants every script to let Claude reason through load and layout questions before replying, and needs to know which IDs qualify.

The feature is thinking, which has Claude work through a problem before it answers. Seven Opus models support it: `claude-opus-5-6`, `claude-opus-5-5`, `claude-opus-5`, `claude-opus-4-8`, `claude-opus-4-7`, `claude-opus-4-6` and `claude-opus-4-5-20251101`. Four Sonnet models support it: `claude-sonnet-5-6`, `claude-sonnet-5-5`, `claude-sonnet-5` and `claude-sonnet-4-6`.

The developer can compare each script's model ID with those names. In the Messages API, thinking is on by default, and where it is off by default, setting the `thinking` parameter turns it on. The value `{"type": "disabled"}` turns it off only on models that accept it.